**Our HTTP client treats any non-200 as fatal. Is that sensible when signing a Claude Enterprise member out through the Admin API?**

Not for a 503. When `POST /v1/organizations/users/{user_id}/sign_out` (in beta) returns 503, send the same request again, and keep sending it until you get a 200. A client that quits on the first 503 leaves you without a successful sign-out.

Handle one other response separately: a 400 that carries `cannot_sign_out_primary_owner`. The resend instruction belongs to the 503, so give this 400 its own branch and report it to whoever is running the incident. The request needs an Enterprise Admin API key with `write:members`, and the email lookup that supplies `user_id` needs `read:members`.